A Cowork project that sat unused for a long time can still be in your list, with its instructions, memory, and other files intact, while its chats and tasks are gone. The files Claude had saved in those chats and tasks outside your folders went with them. Claude Desktop does this once no one has used the project for a span chosen by the organization, possible only in deployments with its own model provider. That span is the deletion period for old chats and tasks.